**Should every 404 on a message thread trigger a resend?**

*My handler treats any 404 from a Claude API thread request as "thread gone" and resends the whole conversation. Is that correct?*

It's too broad. With message threads (beta, `message-threads-2026-08-12`), a continue request that the API can't serve from the stored conversation returns a 404 whose `error.details.error_code` is `thread_not_found`. A request naming a model that doesn't exist returns a 404 as well, so the status alone is ambiguous. Read `error.details.error_code` first, and replay the full conversation in a new create request only for `thread_not_found`.

The response won't explain the failure. It gives no reason, so expiry, a response that was never stored and a request from another workspace can't be told apart by a stated cause.